**Moving an existing `ant` setup over to Amazon Bedrock**

A shell already configured for the `ant` CLI needs cleanup before it can be counted on to reach Claude on Amazon Bedrock. Unset `ANTHROPIC_API_KEY`, `ANTHROPIC_AUTH_TOKEN` and `ANTHROPIC_PROFILE`, drop `--profile`, and remove Workload Identity Federation variables and other cloud platforms' settings. Each outranks the Bedrock region and can redirect the call. With those gone, the latest `ant` version targets `bedrock-runtime` once you name a region, either by passing `--bedrock-region` or by setting `ANTHROPIC_BEDROCK_REGION`.

```bash
ANTHROPIC_BEDROCK_REGION=us-west-2 ant messages create \
  --model global.anthropic.claude-sonnet-5-5 \
  --max-tokens 1024 \
  --message '{role: user, content: "Suggest a name for a bakery."}'
```